**Cleaning up the internal address list on a dual-stack cluster**

An airline's crew-rostering agents run on Kubernetes, and their sandboxes send outbound traffic through the egress gateway. The platform engineer once listed both IPv4 and IPv6 internal ranges in the values so that the gateway could talk to cluster services. Now the engineer is preparing values for the move from 0.17.0 to 0.20.0 of self-hosted Claude Managed Agents.

That list is `egress.gateway.internalCIDRs`. For an upgrade from 0.17.0 or earlier, it calls for two actions. First, delete the IPv6 entries, because the chart refuses them. Second, check that the egress gateway can reach three destinations without that list:

- the Kubernetes API
- DNS
- the self-hosted server

Deployments on Docker Compose, and Kubernetes deployments without this setting, aren't covered by this step.